# Worked example: adapting the Claude Security Bedrock workflow

A team runs the Claude Security plugin's GitHub Action, a vulnerability scanner, on Amazon Bedrock for pull request reviews. Their workflow has `id-token: write` under `permissions` and contains these steps:

```yaml
      - uses: aws-actions/configure-aws-credentials@v4
        if: github.event.pull_request.head.repo.full_name == github.repository || !github.event.pull_request
        with:
          role-to-assume: ${{ vars.AWS_ROLE_TO_ASSUME }}
          aws-region: us-west-2
          # In the scheduled workflow: 21600.
          role-duration-seconds: 14400

      - id: claude-security
        uses: anthropics/claude-plugins-official/plugins/claude-security
        with:
          use_bedrock: "true"
          default_sonnet_model: us.anthropic.claude-sonnet-5
          default_opus_model: us.anthropic.claude-opus-4-8
```

The first step assumes the IAM role, and the second runs the scan through Bedrock. The value 14400 is 4 hours in seconds, matching the role's maximum session duration.

**Change one: adding a scheduled scan.** The team adopts the scheduled sample to scan the whole repository. That workflow uses `role-duration-seconds: 21600`, so the role's maximum session duration rises to 6 hours.

**Change two: a different timeout.** Suppose an engineer edits `timeout-minutes`. The temporary AWS credentials last for `role-duration-seconds` regardless of when the job finishes, so they remain valid after a job that ends early, and a scan that outlasts them fails. The engineer therefore sets `role-duration-seconds` to match the new timeout and confirms that the role's maximum is at least that long.

**Change three: another region.** Moving away from `us-west-2` means editing `aws-region`. If the new region's prefix is still `us.`, that one edit is enough. When the prefix differs, the team replaces `us.` in the `default_sonnet_model` line, in the `default_opus_model` line and in the role's IAM policy.